**We deploy the entire Claude Desktop configuration through Intune, inference provider included. Do our developers still have to type in the hosts their shell commands need?**

No. An MDM profile that holds the whole Claude Desktop configuration sets those hosts itself. Put the hosts that shell commands in Code sessions need to reach in the profile's `allowedEgressHosts` key.

The user-side step, adding hosts under **Capabilities > Allowed egress hosts** in the in-app configuration window, is for the other case, where a profile leaves the local configuration in place. Use `allowedEgressHosts` only in a profile that sets a connection, as yours does. In a profile without one, the key replaces the user's configuration and leaves Claude Desktop with nothing to connect to.